An intern at a nonprofit has been told to add AI-written meeting recaps to the board's Windows app. He wants to know what must be set up first, and how to bail out cleanly if something is missing.

The partner-built Zoom plugin in Anthropic's knowledge-work-plugins repository has a complete Smart Summary example for the Zoom Meeting SDK for Windows, a class called `SmartSummaryManager`. Smart Summary is the AI Companion feature that generates meeting summaries. The class's `Initialize` fetches the controller, then the helper, returning false if either is null. It finally registers `m_handler`, which implements `IMeetingAICompanionSmartSummaryHelperEvent`, using `SetEvent`.

```cpp
bool Initialize(IMeetingService* meetingService) {
    m_aiCtrl = meetingService->GetMeetingAICompanionController();
    if (!m_aiCtrl) return false;

    m_summaryHelper = m_aiCtrl->GetMeetingAICompanionSmartSummaryHelper();
    if (!m_summaryHelper) return false;

    m_handler.m_manager = this;
    m_summaryHelper->SetEvent(&m_handler);
    return true;
}
```